**`claude_code.hook_execution_complete`: result counts**

`claude_code.hook_execution_complete` is the Claude Code OpenTelemetry event that reports the results of the hooks counted in a `claude_code.hook_execution_start` event. Its outcome attributes are:

* `num_success`: hooks that completed successfully
* `num_blocking`: hooks that returned a blocking decision
* `num_non_blocking_error`: hooks that failed without blocking
* `num_cancelled`: hooks cancelled before completion
* `total_duration_ms`: wall-clock duration of all matching hooks